"Usage tier" names the unit that bundles an organization's Claude API limits together. A single tier carries two things at once. One is a spend limit, the maximum monthly cost of API usage. The other is a set of rate limits, which cap requests per minute (RPM) and tokens per minute (TPM). Knowing an organization's tier therefore points to both its monthly cost ceiling and its per-minute ceilings.